A QA tester wants to see with her own eyes that a Zoom bot really captured video. The zoom-meeting-sdk-windows skill's example for the Zoom Meeting SDK for Windows writes every raw frame to disk inside `onRawDataFrameReceived`. It opens `output.yuv` in binary, append mode, so frames pile up one after another, and writes the Y (brightness), U and V (color-difference) planes in that order.

```cpp
std::ofstream outputFile("output.yuv", std::ios::binary | std::ios::app);
outputFile.write(data->GetYBuffer(), ySize);    // Brightness
outputFile.write(data->GetUBuffer(), uvSize);   // Blue-difference
outputFile.write(data->GetVBuffer(), uvSize);   // Red-difference
outputFile.close();
```

Here `ySize` is width × height and `uvSize` is a quarter of that. The skill gives this command for playing the file back, naming the raw format, the pixel layout and the frame size:

```
ffplay -f rawvideo -pixel_format yuv420p -video_size 1280x720 output.yuv
```